For searching and managing transaction, merchant, and payment data from Claude, the Claude marketplace lists a plugin named Square. Its page is claude.com/marketplace/plugins/square, and it carries an "Add to Claude" link that opens in a new tab. The plugin gives access to Square's commerce platform, so the transaction, merchant and payment data in question is data reached through that platform.